**We already run reports by project tag. Is there a separate key or access request for adding chats and sessions?**

The base requirements are the same ones you met for the report by project tag: access, a tag key, and an Analytics API key. A Usage and Cost Analytics API report with chat and session tags reuses those prerequisites. One difference is that tagged projects are optional, so the report doesn't depend on having any.

You also need a tag that members can add to chats and sessions, which an owner enables through the tag's **Chats and sessions** setting in claude.ai. Chat and session tags label work outside projects, and these reports are in beta for eligible Claude Enterprise organizations.